**Limitations of Claude Code cross-session messaging**

Cross-session messaging lets Claude deliver text from one Claude Code session to another, and it has a set of limits that belong to the messaging channel itself. Messages are plain text only, same-machine messages have a size cap, rapid bursts to one same-machine session are refused, message loops are throttled, and long exchanges or reply chains can pause or be cut off. These limits apply wherever the feature runs. They are separate from availability gaps, such as the minimum version (v2.1.224 on macOS, Linux and WSL 2, v2.1.234 on native Windows) or which sessions a given provider can reach.